**Is it true that attackers go after VPNs and routers on purpose because defenders see less there?**

The deliberate targeting is real, according to Mandiant. It reports that attackers deliberately target edge and core network devices such as VPNs and routers, which typically lack endpoint detection and response (EDR) telemetry. Anthropic's Michael Moore cites this finding in his December 2026 article "Seven security projects for defenders to start now." His recommendation is to bring logs from those devices into the same pipeline as your other centrally collected logs, along with logs from hypervisors, SaaS applications, build systems, and your organization's own AI agents.